Picture a lengthy market report, well over 20k tokens, that Claude must analyze. The goal is an answer tied to the report's real wording, with fewer hallucinations (false or context-inconsistent claims). Asking for verbatim extracts before the analysis begins serves that goal, and the approach is recommended for long documents above the 20k-token mark. It is the basic strategy called using direct quotes for factual grounding. Information that matters for an important decision should still be validated.